**I'm an estimator reviewing geometry estimates from the claude-for-manufacturing plugin. If I fix a datum or take out an operation during review, I can record that in the approval block, and it isn't mandatory. Have I got that right?**

You have. The geometry estimate contract in Anthropic's claude-for-manufacturing plugin provides `approval.note` for this. It is an optional field, either a string or null, and it records what the estimator changed or ruled on. The contract's own two illustrations match yours: a corrected datum and a removed operation. The note differs from its neighbors `approval.by` and `approval.at`, which become required once `approval.status` is `confirmed` or `declined`. The note stays optional, and in the contract's worked example, a draft estimate, it appears as `note: null`.